**Q: Can I test the Daily brief deployment while it's paused? I believe manual runs still go through. Also, how do I clean up?**

You can, and you should. The Daily brief quickstart for Claude Managed Agents says to keep the deployment paused during testing. `agents/setup.sh` pauses it on creation, and manual runs work while it is paused.

Two scripts handle cleanup, at different scales. `scripts/reset-state.sh` empties the state store after testing; that memory store holds the bookmarks, ledger, notes and run records. `scripts/teardown.sh` goes further and removes all six resources: the agent, the environment, both memory stores, the vault and the deployment.